Balances in TRES Finance can disagree in four ways, and each leads to a different report. Cost basis may not match quantity, since the cost basis stack can differ from the current balance; Cost Basis Stack Per Wallet shows the individual lots. The current figure may differ from the previous one; check the Previous Amount/Fiat columns in Balance Trends. On-chain may differ from book; open the Historical Token/Fiat Reconciliation tabs in Ledger Reconciliation. The UI may differ from a report; current balances are settled by Asset Balances (`RAW_BALANCES`). This sorting comes from the tres-report-advisor skill in the TRES Finance plugin for Claude Code.